**From ten testers to the whole company**

A Claude Enterprise admin wants a small test group on a plugin now and every member later. While testing lasts, the organization stays at `not_available` and only the test group has a setting of its own, `auto_install` for instance. Widening access has an order: the organization value comes first, and removal of the group's setting comes second, so the testers follow the organization again. The Plugins API calls for the group use its `rbac_group_` ID as `{target}`:

```
POST   /v1/organizations/plugins/{plugin_id}/installation_settings/{target}
DELETE /v1/organizations/plugins/{plugin_id}/installation_settings/{target}
```